**"command not found" after clicking the Claude icon**

On his first day with a new laptop, a backend developer clicks the Claude icon in GoLand and sees "command not found". The Claude Code plugin for JetBrains IDEs doesn't bundle the command-line tool. It runs the `claude` command, so it must be able to find it.

First he verifies in a terminal that Claude Code is installed:

```bash
claude --version
```

If it is installed, he sets the path in the **Claude command** field under **Settings → Tools → Claude Code [Beta]**, for example `/usr/local/bin/claude`.

A teammate who runs Claude Code in WSL needs the WSL command format in that field instead, replacing `Ubuntu` with her own distribution name:

```text
wsl -d Ubuntu -- bash -lic "claude"
```